**Taking what Claude knows with you**

Independent bookkeeper Inés has built up months of context in Claude about her clients' reporting cycles and her spreadsheet conventions. She wants a backup on her laptop, and she may try a different AI service for one project.

Exporting Claude's memory is done by copy and paste. First she displays the memory. In the new memory experience, she goes to **Settings > Your Claude** and selects "Manage" next to **Your memory** (or opens **Settings > Memory** in the older Settings layout). She can instead ask Claude in a chat, "Write out your memories of me verbatim, exactly as they appear in your memory."

Then Inés copies the text and pastes it into a local file on her computer. She can keep that file as a backup or bring its contents to another AI service.